A sales operations analyst keeps a hand-typed spreadsheet of which Claude artifacts are featured for which team. It is always out of date, and he cannot tell which featured items target the whole company and which target a single group.

The Compliance API can replace the spreadsheet. `GET /v1/compliance/activities` returns a `claude_artifact_organization_pin_updated` activity when an artifact is pinned so members see it first among the organization's shared artifacts, or when that pin is removed. Two fields answer his question:

- `claude_artifact_id` is the tagged ID of the artifact that was pinned or unpinned.
- `group_id` is optional and holds the tagged ID of the group the pin is for.

When `group_id` is absent, the pin is for the whole organization, so his script should file such entries as company-wide rather than as missing data. Neither kind of pin changes who can open the artifact.